A team testing a calendar-scheduling agent records outgoing requests through a proxy and compares each one with a saved snapshot of the full conversation. With a newer Claude SDK, the later requests in the tool loop contain only the newest messages, and the comparisons fail.

The cause is the beta tool runner's default. In SDK releases that ship the message thread helper (Python `anthropic` 2.2.0, TypeScript `@anthropic-ai/sdk` 1.2.0, or later), the runner uses a message thread on platforms that support them. This beta Messages API feature keeps the conversation on the server for a short time. The thread is turned off when the runner is created:

```python
tool_runner(..., thread=False)
```

```typescript
toolRunner({ ..., thread: false })
```

Turning it off also suits code that changes `system` or `tools` between turns, which a thread does not allow.